**Timeline: monday.com's move to an agent-first platform**

**May 2025.** monday.com holds an internal "AI month," four weeks dedicated to shipping AI features or products across the company. Adoption is strong, but the team soon hits a ceiling with features added onto existing workflows.

**The rebuild.** The company reimagines monday as a place where people and agents get work done together. Direction, UX, technology, pricing, the trust model, and the company's own definition of good are all in motion simultaneously. The team later concluded that small teams with clear ownership and fast decision rights stayed close to that detail, which layers of stakeholders would lose. It also found the mental model harder to change than the technology, because people naturally want to protect quality and keep improving what works. Getting teams from "how do we responsibly improve the current product?" to "how do we responsibly rebuild it for a different future?" took longer than the technical work.

**May 2026.** The rebuilt product launches.

**August 20, 2026.** Anthropic publishes its article on the transition, reporting more than 5 million customer interactions with agents since launch. It describes Cooke, the family-owned seafood company, running project delivery, resource management, and contract management on Claude and monday together. Across roughly 200 active and proposed projects, Cooke's product managers use Claude to draft initial project plans from approved charters and requirements, produce status reports, and surface risks and issues that go straight into their RAID logs in monday.